**What is `anthropic-java-ecosystem-test` for?**

It is the module of the anthropics/anthropic-sdk-java repository that verifies the SDK still works for downstream consumers, meaning code that uses the library. It does three things. First, it runs ProGuard/R8 shrinking checks. Second, it executes a Java consumer on a real Java 8 runtime, which matches the Java 8+ requirement listed in the README. Third, it compiles and runs a Kotlin consumer using the Kotlin 1.8.20 compiler. Together these cover code shrinking, Java 8 execution and use from Kotlin.